**Questions and answers about Anthropic's Console prompt generator**

*Are the generated prompt templates ready to use without changes?*
They are not always. In its May 20, 2024 announcement, Anthropic said that the prompts do not always produce perfect results, although they often do better than those hand-written by newcomers to prompt engineering. Users can edit the templates, so a quick adjustment is possible when one falls short.

*How can a developer check a template's behavior?*
The templates double as an evaluation tool. Their variables, which are input fields for custom data, use handlebars notation such as `{{CODE}}`. With a content moderation template, for instance, a developer can upload a content policy and a range of chat transcripts, see how Claude behaves, and confirm that the application will respond appropriately across varied situations.

*What does the generator run on?*
It is based on one long prompt with three features that Anthropic described. The prompt includes numerous examples of task descriptions and prompt templates. It encourages Claude to plan the structure of a template before writing it. It also has a strong "spine" of XML tags that mark where each section begins and ends, which enhances legibility.

*Can developers read that prompt?*
Yes. Anthropic made the full prompt viewable in a Colab notebook.

*Did any customer report results?*
The announcement spotlighted ZoomInfo, a go-to-market platform that uses Claude to make actionable recommendations for its customers. Anthropic reported that prompt generation helped ZoomInfo significantly shorten the time needed to build a minimum viable product (MVP) of its retrieval-augmented generation (RAG) application while improving output quality.